**Q: I figured Claude reaches out to my MCP server by itself, so my app code never touches the MCP client. Right?**

Not in an application that has its own client, like the CLI built in the Claude Academy course "Introduction to Model Context Protocol". There, your code is the one that uses the Model Context Protocol (MCP) client, and it does so at two points. The first comes before Claude answers: your code asks the client for the list of available tools so that it can send that list to Claude. The second comes when Claude requests a tool: your code uses the client to execute that tool on the MCP server. Claude chooses the tool, while your application does the fetching and the executing.